**Checking the progress of an MCP connector submitted to the Claude directory**

Six statuses describe an MCP connector submission: **Draft**, **In review**, **Changes requested**, **Not approved**, **Approved** and **Published**. They aren't a sequence that every connector follows from start to finish. To see which one applies, open the connector from the developer portal's list of submissions. The current status, a one-sentence explanation and any next step are on the card at the top of the connector's page.